An esports league's Discord bot is getting an internal wiki. One draft article covers how the bot gets match scores back from Claude as fixed fields; another covers a bracket-update tool marked `strict: true`. The author plans to describe them as unrelated machinery.

On Claude Platform, they share their machinery. The score extraction uses structured outputs, which make Claude's response follow a JSON schema sent with the request. The tool setting turns on strict tool use. Both run on the same grammar pipeline.

One practical result is that a single data-handling paragraph serves both wiki articles. Zero data retention (ZDR) eligibility is qualified for each: prompts and Claude's outputs are not stored, only the JSON schema is cached, for up to 24 hours since last use, and restrictions apply to Covered Models.